**Diagnosing a conversation that lost its earlier reasoning**

When a continued conversation appears to lack the reasoning built up on Claude Fable 5.2, ask two questions. Did a fallback or router send this turn to Claude Fable 5? That version cannot use the newer model's reasoning. Was the saved transcript submitted under an account other than the original or one linked to it? The Claude API discards reasoning that another account produced. In both cases, what went missing is the set of Claude Fable 5.2 `thinking` blocks.